**SDK support for the Managed Agents `auto` policy, by language**

`auto`, the server-evaluated permission policy of Claude Managed Agents, has a typed form starting at these SDK releases:

| SDK | Minimum version |
|---|---|
| Go | 1.72.0 |
| Java | 2.63.0 |
| PHP | 0.48.0 |
| C# | 12.48.0 |

Below those versions, upgrade or build the request with cURL or `ant`. Python, TypeScript and Ruby send `{"type": "auto"}` untyped, as a dict, object literal or hash. In Python and TypeScript the value type-checks only from the release that adds it, but the wire API accepts it regardless.